**Q: My `checkout` hook for our Claude Code self-hosted runners assumes it always gets a ref to check out, since I figured it only handles the repos picked when the session is created. Is that safe?**

No. A `checkout` hook is the lifecycle hook that can handle cloning on a runner in a Claude Code self-hosted environment (public beta on Team and Enterprise plans), and it isn't limited to the repositories chosen at creation. When a session resumes, the hook also runs for any repository that was added mid-session. For that added repository, the environment variable `CLAUDE_RUNNER_REPO_REF` is empty. Write the hook so that an empty `CLAUDE_RUNNER_REPO_REF` is a case it handles, instead of assuming that the variable always holds a value.